**A milder sentence is a different claim**

Replacing "the process was out of control from 08:20" with "a process variation was observed" changes what an 8D report asserts, and the replacement is untrue. Such rewording falls outside redaction, whose job is limited to taking out information that the customer should not have. "Do not soften the finding" is one of two prohibitions placed on the redaction pass for customer-facing 8Ds by the root-cause-capa skill in Anthropic's Claude for Manufacturing plugin.